When Anthropic pulled Claude Haiku 4.5 out of the model selector for Free, Pro, and Max users on October 29, 2026, another Haiku model took its place. In chat, Claude Cowork, and Claude Design on those three plans, the successor was Claude Haiku 5.5. A Pro subscriber looking for a Haiku model in chat after that date chooses Haiku 5.5.